**Lifecycle order in the Zoom Video SDK for web**

`createClient() → init() → join() → getMediaStream()` is the lifecycle order for the Zoom Video SDK on the web, as given in the session join pattern example of the Zoom plugin's video-sdk skill. The plugin is partner-built and is kept in the anthropics/knowledge-work-plugins GitHub repository. The four calls create the client, initialize it, join a session and obtain the media stream, in that order.

```javascript
client = ZoomVideo.createClient();
await client.init(config.language, config.dependentAssets, config.options);
await client.join(topic, signature, userName, password);
stream = client.getMediaStream();
```